Running many sessions in Claude Managed Agents (beta) does not mean repeating the setup. Two objects are made a single time and shared: the agent and the environment. A new session only points to them, using the `agent` argument for the first and `environment_id=environment.id` for the second. In Python, with `agent` already created:

```python
environment = client.beta.environments.create(
    name="weather-env",
    config={"type": "cloud", "networking": {"type": "limited", "allow_package_managers": True}},
)

first = client.beta.sessions.create(
    agent={"type": "agent", "id": agent.id, "version": agent.version},
    environment_id=environment.id,
)
second = client.beta.sessions.create(
    agent={"type": "agent", "id": agent.id, "version": agent.version},
    environment_id=environment.id,
)
```